**Q: I'm reading through next-steps as a hooks example. Which hook puts the suggestions on screen, and what clears them?**

Two hooks split that work in the next-steps plugin from the anthropics/claude-plugins-community repository. The `ui.render` hook on `AbovePrompt` draws the suggested prompts as buttons above the input box. The `turn.start` hook hides them, so they go away when a new turn begins. Both belong to the plugin's function hooks in `hooks/register.tsx`. The suggestions themselves are requested on a third hook, `turn.complete`, which forks the session with `$.model.fork`. The buttons draw in the terminal, and other surfaces show nothing.